**`autoConnectIde` in `/config` and its per-session override**

`autoConnectIde`, the Claude Code global config key for connecting to a running IDE from an external terminal, shows up in `/config` under the label **Auto-connect to IDE (external terminal)**. That entry appears when Claude Code runs outside a VS Code or JetBrains terminal. For a single session, `CLAUDE_CODE_AUTO_CONNECT_IDE` takes precedence over the saved key, and it works in either direction, on or off.